**Questions and answers about Claude Approvals**

Claude Approvals is one of two agents that entered public beta as part of Anthropic's Claude Ship on November 23, 2026. The answers reflect what Anthropic stated at that launch.

*What does it approve?*
The agent applies an approval policy, which is a file the team writes in its repository. Anthropic says the agent is designed to approve only the changes permitted by that policy.

*What makes it start, and who can stop it?*
Merging a policy file to the repository's default branch starts Claude Approvals. Turning it off is something an Owner can do.

*Can a team see the policy's decisions first?*
Yes. A team can start in observe mode, which reports what the policy would decide. Observe mode is not free, because the agents are billed on tokens through usage credits in that mode too.

*Does switching off Code Review prevent review charges?*
Not necessarily. Code Review is the reviewing part of Claude Ship, and a Claude Approvals policy can start billed reviews even where it is off.

*Will a person always look at a change before it merges?*
There is no such guarantee. The organization's settings and its GitHub branch rules determine what merges. Where the approval policy and those rules allow it, a change can merge with no person's review.